**How far the eligibility statement reaches**

An eligibility status holds for specific endpoints, so it helps to know how many. For Claude's adaptive thinking (per-request reasoning whose length the model picks), the count is one. Eligibility for zero data retention, restricted in the case of Covered Models, and eligibility for HIPAA are both tied to a single Claude Platform path, and that path is `/v1/messages`. No second endpoint appears alongside it.